Kofi's operations team keeps dozens of incident procedures in one folder and adds new ones often. Writing a separate Terraform block for each file would be tedious, so he looks for a way to publish the whole folder to Claude.

The documentation of the Anthropic Terraform provider shows how with `anthropic_beta_skill`, the resource that manages a Claude skill, a directory of files with a `SKILL.md` at its root. A `dynamic "file"` block loops over the result of `fileset` and sets `path` and `source` for each file. In the example, the directory is `runbooks`:

```terraform
resource "anthropic_beta_skill" "from_directory" {
  dynamic "file" {
    for_each = fileset(path.module, "runbooks/**")
    content {
      path   = file.value
      source = "${path.module}/${file.value}"
    }
  }
}
```

This publishes every file under `runbooks/`. One condition applies: the directory's name must match the `name` in its `SKILL.md`, so `runbooks/SKILL.md` has to carry the name `runbooks`.